`If-None-Match` is required on four kinds of write to a customer-held Amazon S3 bucket with Enterprise Frontier Safeguards (EFS) on Claude Platform: transcripts, setup probes under `transcripts/test-setup/*`, review summaries and review notices. With it present, S3 refuses a write onto an object name that is already taken. The policies of the transcripts and review roles demand it with the condition below. The grant for `review-cases/*` is the exception and has no such condition.

```yaml
"Null":
  s3:if-none-match: "false"
```